To start a Slack channel's Claude Tag settings over without losing its sessions and memory, clear the settings one and all through the Claude Tag API, leaving out the reply mode because clearing it isn't possible. An error of `runner_pool_restricted` calls for a resend that omits the environment setting. Whether Claude is on then comes from inheritance, and the channel's own Bundle attachments remain until each Bundle is detached. This procedure is called a channel reset, and the API is a beta for Claude Enterprise organizations.